**We're on Claude Platform on AWS. What goes in `external_key_id` for a KMS key, and what rules does the key have to meet?**

On Claude Platform on AWS, the `external_key_id` argument of the Anthropic Terraform provider's `anthropic_workspace` resource takes the AWS KMS key's ARN. This is the argument that attaches a customer-managed encryption key to the Workspace.

Your organization's own key must be a single-Region key located in the same Region as the Workspace. If that key lives outside the Workspace's AWS account, it can be attached only by updating an active Workspace. On this platform the key is validated against the Workspace at the moment it is attached, so a problem with the key policy is reported as an error on that request.